**Q: Our monitoring used to show `completed` for turns that had clearly given up after API retries. Has the Claude Agent SDK for TypeScript fixed how it reports those endings?**

It has. Version 0.3.204 of the TypeScript SDK added four `terminal_reason` values: `api_error`, `malformed_tool_use_exhausted`, `budget_exhausted` and `structured_output_retry_exhausted`. Before that release, turns that died on exhausted API retries or on a malformed-tool-use give-up reported `completed`, which explains what you saw. Results for budget exhaustion and structured-output exhaustion left `terminal_reason` out altogether. The release also changed command tracking: commands consumed by such turns began reporting the `command_lifecycle` state `cancelled` instead of `completed`. Update your monitoring to recognize all four values.